Camping-gear rental customers ask two kinds of questions: "Is this tent free on Friday?" and "Which of your tents are free all July?" The shop's developer wonders whether one availability tool can serve both a single lookup and a looping script on `claude-opus-5-6`.

It can. With programmatic tool calling on the Claude API, which requires the `code_execution_20260120` or later code execution tool, a definition may list both callers:

```json
"allowed_callers": ["direct", "code_execution_20260120"]
```

Claude may then call the tool directly or from code in the container. The recommended practice, however, is one caller for each tool, because a single value tells Claude more clearly how best to use it. The developer picks `["direct"]` if single lookups dominate, or `["code_execution_20260120"]` if multi-date sweeps do. Whichever is chosen, the client stays ready for a direct call, since the field guides Claude without hard enforcement.